**Q: I'm new to all this. What is anthropics/prompt-eng-interactive-tutorial on GitHub actually for?**

That repository holds Anthropic's Prompt Engineering Interactive Tutorial, a course on writing prompts for Claude. In the README's words, it is intended to provide "a comprehensive step-by-step understanding of how to engineer optimal prompts within Claude." The course is built to give learners many chances to practice writing and troubleshooting prompts themselves, through chapters that pair a lesson with exercises. One caution applies before you start: the tutorial is no longer maintained, since it was written for models that have been retired, and the repository will be archived on or after December 21, 2026.